One agent in Claude Managed Agents (beta) can delegate to subagents, write dynamic workflows that run many agents in the background, and consult an advisor model, with a separate on or off choice for each. To get that combination, add a `multiagent` block to the agent's definition and set its `type` to `multiagent_20261001`, a value unavailable on Amazon Bedrock. In JSON the setting looks like this:

```json
{
  "multiagent": { "type": "multiagent_20261001" }
}
```